**Q: Segment revenue on the S&P Global equity research tear sheet: how many years, and what if there's none?**

Two years. For the Revenue & Segment Breakdown on its Equity Research Tear Sheet, the S&P Global tear-sheet skill in anthropics/financial-services has Claude query revenue by segment for the last 2 fiscal years, because year-over-year (YoY) growth needs 2 years of data. The query, labeled Query 2b, reads:

```
[Company] revenue by segment business unit last 2 fiscal years
```

When segment data is unavailable, Claude is told to skip the Revenue & Segment Breakdown altogether and not to leave a blank table in the document.